**It's our bucket, so surely we can tidy up what Anthropic left behind?** *Our storage lead wants the stray objects gone from our live EFS bucket.*

Hold off on that. In a customer-owned Amazon S3 bucket for Enterprise Frontier Safeguards (EFS, in beta), leave the objects that Anthropic writes as they are. That includes leftovers while a workspace uses the bucket: `slab/` objects that were never deleted, the growing `slab-manifest/` prefix, and untracked objects under `media/`. If your organization can't keep them, contact your Anthropic account team instead of removing them yourself. The exception is when you're deleting the storage destination, the step that ends Anthropic's use of a **Draining** bucket. That process has its own rules for when to clear what remains.